**Promptfoo in the Claude Text to SQL guide**

Promptfoo is an open source LLM evaluation toolkit. The Claude Cookbook guide "Text to SQL with Claude" (September 23, 2024) uses it to build a framework for testing how well Claude converts natural-language questions into SQL. The configuration lives in `evaluation/promptfooconfig.yaml`. Two commands cover the workflow: the first runs an evaluation, and the second renders its results.

```bash
promptfoo eval
promptfoo view
```